A delivery company sends short text-message updates written by Claude, and every message must fit a tight length limit. After learning that Claude's output can be marked as AI-generated, the developer assumes the mark is made of invisible characters. She begins writing a cleanup filter to strip them out and pads her token estimates to allow for the overhead.

Neither precaution is needed for this purpose. The mark is Anthropic's text watermark, which text generated by supported Claude models carries. It adds no hidden characters to the output, so a filter hunting for watermark characters has nothing to remove. It also adds no tokens, so her estimates need no allowance for it. She can drop both workarounds and keep her existing response handling, since Anthropic's text watermark requires no change to how Claude API responses are processed.